**Taking `https://search.abc123.tunnel.anthropic.com/mcp` apart**

Each piece of this address comes from a different place in a Claude Enterprise MCP tunnel deployment. The leading label, `search`, is a route name that the engineer chose in the proxy config. The middle, `abc123.tunnel.anthropic.com`, is the tunnel domain, which claude.ai shows on the tunnel's page. The ending, `/mcp`, is the path of the MCP server itself. Joined in that order, they form the connector URL that is entered for the server's custom connector.